An engineering manager at an insurer is asked to approve removing the reasoning step from a Haiku 5.5 agent. She wants measured numbers on what that gains and what it loses.

The Claude Cookbook's latency optimization guide, published November 2, 2026, tested `thinking: {"type": "disabled"}` on its claims-agent eval. At `high` effort, turning thinking off cut Haiku 5.5's p50 (median task time) by 1.2 seconds, from 4.9s to 3.7s. It cut p90 (the time within which 90% of tasks finish) by 6.8 seconds, from 15.7s to 8.9s. Accuracy fell 24 points, from 97.5% to 73.5%.

Lowering effort with thinking off saved slightly more time without recovering quality. At `medium`, p50 was 3.4s with 70.9% correct, and at `low` it was 3.3s with 72.0% correct. Latency changes with service conditions, so she should rerun the comparison on her team's own eval.